Sam supports a newsroom where reporters use Claude Desktop on third-party (3P) through an in-house LLM gateway. A reporter forwards an error mentioning SSL, and Sam, assuming a login fault, starts resetting her account at the identity provider.

Certificate errors in this setup have two origins. One is the chain of TLS certificates behind the gateway's address. The other is a missing client certificate. Sam should turn his attention to those two places.

For a chain problem, a typical message is `SSL certificate verification failed (UNABLE_TO_VERIFY_LEAF_SIGNATURE)`, which means Claude Code couldn't find the certificate authority that issued the gateway's certificate. When the gateway requires a client certificate and Claude Code has none, sessions can fail with `Unable to connect to API (EPROTO)` or `No required SSL certificate was sent`. The exact wording tells Sam which origin to pursue.